**How many roles can a hillclimb transcript turn have, and which ones cover tool activity?**

Five. A `Turn` in the hillclimb state schema (v2) takes the role `"system"`, `"user"`, `"assistant"`, `"tool_call"` or `"tool_result"`, and the last two are dedicated to tools. On those turns, `content` is still a string: pretty-printed arguments for a call, the pretty-printed result for a result. The tool's name goes in the optional `name` field, which applies to both tool roles. A call to a hypothetical `get_weather` tool looks like this:

```json
{
  "role": "tool_call",
  "name": "get_weather",
  "content": "{\n  \"city\": \"Lisbon\"\n}"
}
```

The arguments are serialized into the string rather than passed as a nested object.